An IT administrator at a game studio, Devon, has been asked to give the developers a place to send Claude's coding sessions so that the work runs on the studio's own machines. He needs to create a Claude Code self-hosted environment, a feature in public beta on Team and Enterprise plans that runs cloud sessions on infrastructure the organization operates.

To create one manually, Devon opens the **Cloud environments** page in the claude.ai admin settings, at claude.ai/admin-settings/cloud-environments. Under **Self-hosted environments** he selects **New**, types a name for the environment, and selects **Create**.

The **New** button doesn't appear until an Owner has turned on **Allow self-hosted environments** on that same page. If Devon doesn't hold the Owner role, someone who does can create the environment and hand him its secret, which the runner process on the studio's host then uses.